**Q: I named my Claude deployment in Microsoft Foundry `my-claude-deployment`. That's just a portal label and I still send the model ID in requests, right? And can I rename it later?**

No on both counts. The deployment name is the value your API requests pass in the `model` parameter. It defaults to the model ID, which is why the two often look identical, but a custom name takes the model ID's place. The name is also fixed once the deployment is created.

With the Python SDK and an `AnthropicFoundry` client:

```python
import os
from anthropic import AnthropicFoundry

client = AnthropicFoundry(
    api_key=os.environ.get("ANTHROPIC_FOUNDRY_API_KEY"),
    resource="example-resource",
)

message = client.messages.create(
    model="my-claude-deployment",
    max_tokens=1024,
    messages=[{"role": "user", "content": "Hello!"}],
)
```

Replace `example-resource` with your Foundry resource name.